# Worked Example: Importing Twice into Claude Desktop on 3P

Dana belongs to a claude.ai Team workspace whose owner has turned on **Allow members to export their own data**. Her laptop has Claude Desktop installed and running in third-party (3P) mode, and her administrator has turned import on.

**Monday.** Dana goes to **Settings > Import & export**, clicks **Import…**, and the **Import from Claude** wizard opens. She imports her claude.ai chats and projects. A teammate asks whether Dana could export his chats as well. She can't, since member data export lets each workspace member download only their own history and gives no one access to another member's data. He has to run his own import.

**Tuesday.** In Claude Desktop, Dana deletes two imported chats and one imported project that she no longer wants.

**Wednesday.** She starts three new chats on claude.ai, then looks for them in Claude Desktop. They aren't there. Monday's import was a one-time copy, and claude.ai activity that comes later appears in Claude Desktop only after another import.

**Thursday.** Dana opens the wizard from the same settings page and imports from claude.ai a second time. The result:

| Item | After the second import |
|---|---|
| Three chats started Wednesday on claude.ai | Now in Claude Desktop |
| Chats imported Monday and kept | Still one copy each, with no duplicates |
| Two chats and one project deleted Tuesday in Claude Desktop | Back again |

The last row is the side effect of importing again: chats and projects deleted in Claude Desktop since the earlier import return. Dana deletes those three items once more.